**Q: Can the Managed Agents poller hand each job to my own launcher? I don't want tools executing inside the polling process. And what would my launcher receive?**

Yes, that is the purpose of `--on-work`. In self-hosted Claude Managed Agents (beta), `ant beta:worker poll` normally runs tools in process. Give it `--on-work` and a script, and it calls that script for every work item it claims from the environment's queue.

```bash
ant beta:worker poll --on-work ./launch.sh
```

Input reaches the script by two routes. Session details arrive as environment variables, such as `ANTHROPIC_SESSION_ID`. The work item itself arrives as JSON on standard input:

```bash
#!/bin/bash
work_item_json="$(cat)"
echo "Claimed session $ANTHROPIC_SESSION_ID"
```